**Q: Our team has a working Claude API integration with no caching at all. Do we need to work out cache breakpoints by hand before we can save anything?**

No. Claude Platform has two routes to prompt caching that take little work. With automatic caching, the cache breakpoints (the markers for the prefix to be cached) are placed for you. If you'd rather have caching added to your existing code, Claude Code ships with a Claude API skill that does it from one prompt:

```text
/claude-api add prompt caching to this integration
```

So the choice is between letting automatic caching handle placement and letting the skill in Claude Code modify the integration. Neither requires you to design the breakpoint layout yourself first.